A marketing automation specialist finds that the skill behind her report generator no longer produces the layout it did on Monday. She suspects that a colleague published a newer version or removed the one she relied on.

Changes to skill versions made through the Skills API appear in the Claude Compliance API's activity feed, `GET /v1/compliance/activities`. `platform_skill_version_created` is logged when a version is created via `POST /v1/skills/{skill_id}/versions`. `platform_skill_version_deleted` is logged when a version is deleted via `DELETE /v1/skills/{skill_id}/versions/{version}`. A third type, `platform_skill_version_content_downloaded`, records that a version's content was downloaded through the Skills API, which tells her whether a copy of a version was fetched.

```http
GET /v1/compliance/activities?activity_types[]=platform_skill_version_created&activity_types[]=platform_skill_version_deleted&activity_types[]=platform_skill_version_content_downloaded
```

The `activity_types[]` filter used here cannot be combined with `exclude_activity_types[]`.